# Audit checklist: what your authentication library still does for you

Use this list before shipping an app that combines an authentication library with Sign in with Claude. The feature is a Beta Service, and its behavior can change. The flow has five steps: redirect the browser (1), check the callback (2), exchange the code (3), validate the ID token (4), and create or link the account (5).

**Did you swap in your own token request?**
If so, find out whether the library still runs the checks in Steps 2 and 4, because it might skip them. NextAuth.js v4 does skip them once its token request is replaced. In that case, confirm that your own code does the following:

- It checks `state` and `iss` when the callback arrives.
- It validates the ID token, and the validation includes the signature.

**Do those checks have stored values to use?**
An app that starts the flow with a pushed authorization request (PAR), in which the back end posts the values to `auth.claude.com`, makes a new request on every click. It saves `state`, `nonce`, the code verifier and the returned `request_uri` in the user's session. Steps 2 to 4 read `state`, `nonce` and the verifier from there.

**Is the library allowed to link accounts by email address?**
Allow this only if it obeys every rule of the account-linking step. The address comparison is one set of those rules:

- Only the letters A to Z are lowercased. A built-in case function might change other letters too, so it isn't used.
- The complete addresses must then be identical.
- Dots stay, and so does anything after a `+`.

Under these rules, `Ana@example.com` matches `ana@example.com`, while `ana+shop@example.com` does not. A looser match could let your user into another person's account.